**Q: What kinds of data does the Kpler connector for Claude actually reach?**

The Claude marketplace listing for the Kpler MCP connector names seven areas of Kpler's maritime and commodities intelligence. They are trade flows, which the listing describes as analyst-verified; AIS vessel tracking; port calls; refinery operations; freight markets; compliance risk; and supply/demand balances. The range therefore runs from the movements of individual ships, through tracking and port calls, to market-level subjects such as freight and the balance between supply and demand. Claude's access to all seven areas through the Kpler connector is read-only.